# Design Note: Handling Responses From Delete RBAC Group

This note covers an internal admin tool that removes RBAC Groups by calling the Claude API at `DELETE /v1/organizations/rbac_groups/{rbac_group_id}`.

**Scope.** The tool is built for Claude Enterprise organizations, the only ones with access to the RBAC Groups API. It does not offer deletion for a group that came from an identity provider (source type `"scim"`) when a directory is connected, because the API cannot delete that group in that state.

**Beta status.** The endpoint appears under beta in the Claude API reference, and its return type is named `BetaDeletedRBACGroup`. The tool keeps the call in one module so that the beta dependency is easy to find.

**Success path.** On HTTP 200 the body resembles this:

```json
{
  "id": "rbac_group_012rppKaSVsmTo6NqRDXQXNF",
  "rbac_group_id": "rbac_group_012rppKaSVsmTo6NqRDXQXNF",
  "type": "rbac_group_deleted"
}
```

The tool logs all three fields. In the body shown, `id` and `rbac_group_id` contain an identical group ID, and `type` is `rbac_group_deleted`.

**Failure path.** The tool records both the HTTP status and the value of `error.details.error_code`. Status 403 can arrive with the code `sandbox_egress_restricted`. Status 400 can arrive with `rbac_group_grants_owner_access` or `rbac_group_owner_access_unconfirmed`. Each of these gets its own branch, and a default branch displays anything else, including the general HTTP errors, to the administrator unchanged.